**Safety briefing: the Browser Toolset Quickstart**

*Core risk.* The Browser Toolset Quickstart, the minimal example of Claude's browser toolset in anthropics/claude-quickstarts, lets a model operate a Chromium tab. Its README cautions that whatever pages the model visits affect what it does next. The quickstart therefore belongs in a sandbox with egress controls, running on a throwaway browser profile, and should not be run against an everyday browser. Anyone planning to point it at something else should first read "Running a browser toolset safely", found in `browser-toolset.md` of the Python and TypeScript Anthropic SDK repositories.

*URL policy.* A URL policy decides which addresses the model may open. The `run` script supplies a sample one, named `example_policy` in `run.py` and `examplePolicy` in `run.ts`. It lets through the empty tab and http(s) pages whose hosts appear in the `ALLOWED_DOMAINS` variable, including subdomains, and nothing else. That variable is a comma-separated list whose default is `example.com,iana.org`; if it is set to an empty value, no host is admitted. The sample marks where a policy plugs in. It is not a production policy.

*Gap in the policy.* The example driver does not intercept requests. The policy evaluates the address the model asks for, not the requests the browser makes by itself. A redirect, or an image or script loaded by an allowed page, can still contact a host the policy would turn down. Egress rules are the way to block that traffic.

*Human approval.* A `confirm` hook asks a person before a tool runs. It is supplied as the toolset's `confirm` option, in the same place as the URL policy. None of the tools the example driver enables needs one.